`client.beta.sessions.events.send` in the TypeScript SDK delivers an interrupt to a Claude Managed Agents session. The first argument is the session ID. The second is an object whose `events` array holds an event of type `user.interrupt`, which halts the running agent and forces the session into `idle`, unless the session is paused at its budget.

```ts
await client.beta.sessions.events.send(sessionId, {
  events: [{ type: 'user.interrupt' }],
});
```